**`--append-subagent-system-prompt` in Claude Code**

The `--append-subagent-system-prompt` flag adds your text to the end of every subagent's system prompt when Claude Code runs in non-interactive mode. Nested subagents receive the text too. A forked subagent is the one exception, since it reuses the conversation's own prompt. The flag needs Claude Code v2.1.205 or later.

```bash
claude -p --append-subagent-system-prompt "Keep summaries short." "Review my changes"
```